A patch that changes nothing is rejected, and so is one that alters a protected file, breaks another test, or leaves its proving test (the failing test that demonstrated the bug) unpassed. Code applies these four checks, with no agent deciding the outcome. They govern which fixes stand in `pr_review_crew`, the Claude Agent SDK pull request recipe in anthropics/claude-cookbooks.